**If the Legal plugin for Claude automates our contract review, I assume a lawyer still has to look at what comes out. Is that right?**

Yes. The plugin's marketplace listing says so directly: "All outputs should be reviewed by licensed attorneys." That applies to everything the Legal plugin automates, which the listing gives as contract review, NDA triage, compliance workflows, legal briefings and templated responses. Each of those five areas can be configured to match an organization's playbook and its risk tolerances, so the work follows the team's own positions. Even with that configuration in place, the listing calls for attorney review of the results.